**Just checking: if I find a freelancer through Fiverr's MCP in Claude, I still have to pay on Fiverr's own site, right?**

That's right. Fiverr's listing in the Claude marketplace states it plainly: "All payments and project checkout happen on fiverr.com, not inside this MCP." Inside the conversation with Claude you can search for freelancers, look at their ratings and reviews, browse their gigs and pricing, and talk to Mira, Fiverr's AI headhunter. When you have chosen someone and want to check out the project or pay for it, you do that on fiverr.com.